A logistics company runs an agent that looks up shipments in its warehouse system. Lookups for one day work, but a request for a whole year of shipment history never delivers data, and the developer starts hunting for a timeout or a network fault.

The agent runs on self-hosted Claude Managed Agents and reaches the warehouse system through a Model Context Protocol (MCP) server, which gives agents tools for working in other systems. The likely cause is size. A self-hosted Claude Managed Agents server refuses any MCP server response larger than 8 MiB, so a full-year dump above that size is turned away.

The fix belongs in the warehouse tool or in the request. The developer can have the tool return one month at a time, or only the fields that the agent needs, so that each response stays within 8 MiB.